A trail search in Claude can come back already narrowed to dog-friendly routes even though the current request says nothing about a pet. That can happen when the person mentioned having a dog in a previous conversation. Claude carries such details forward through memory and applies them when it suggests a connected app, an outside service linked to Claude, so that the suggestion fits the person more closely.